**Q: Someone on my team already made an MCP tunnel in the Claude Console. How do I get the Helm chart to use that one instead of spinning up its own?**

Set `tunnel.id` in `values.yaml` to the existing tunnel's ID, which starts with `tnl_`:

```yaml
tunnel:
  id: "tnl_..."
```

With programmatic access (Workload Identity Federation), that key decides the behavior of the Anthropic Helm chart for MCP tunnels, a research preview feature on Claude Platform. A tunnel ID attaches the deployment to the Console-created tunnel. An empty string, `id: ""`, tells the setup hook to create a tunnel during the install. Record your teammate's tunnel ID from the Console and fill it in before running `helm install`, because installing with the field empty gives you a new tunnel.